# Design note: treat Graph consent as its own step in a Claude for Outlook rollout

**Context.** Rolling out Claude for Outlook across an organization involves two actions. One is the deployment of the add-in through Integrated apps. The other is a one-time Microsoft Graph consent for the whole tenant, needed because the add-in reads mail and calendar data through Microsoft Graph. Finishing the first does not complete the second.

**Owner.** Assign the consent to a Global Administrator or a Cloud Application Administrator, the two roles that can give it.

**What gets approved.** Microsoft's permissions screen lists `Mail.ReadWrite`, `Calendars.Read`, `User.Read`, and `offline_access`. Once the administrator selects Accept, all users in the organization can work with the add-in without further Microsoft prompts.

**Timing.** The consent is effective immediately. Only the add-in rollout can take up to 72 hours.

**Effects of skipping consent.** The Claude setup screen may greet people with one of these messages:

- "Connect your mailbox"
- "Your admin needs to approve access"
- "Couldn't connect to Microsoft Graph"

People who try again from there may land on Microsoft's own "Need admin approval" window. An organization that blocks sensitivity labels has one more effect to plan for: its users see "Can't check this email's label" on received email until consent is granted.

**Decision.** List the consent as a separate task in the rollout plan, with a named administrator.